**Do I have to remember to switch off Anthropic Human Review after enabling EFS?**

*I'm going through our workspace settings one by one and don't want to miss a toggle.*

There's nothing to switch off. Enterprise Frontier Safeguards (EFS), the beta Zero Data Retention offering for eligible organizations that use Claude's most capable models, always has Anthropic Human Review off. Nobody at Anthropic reviews your data through that process in an EFS workspace.

Monitoring doesn't stop, though. Automated safety monitoring, meaning the automated systems that look for patterns of misuse across many requests, still checks your traffic. No person sees your content during that step. With EFS, those systems analyze data stored in your cloud account, and your own team reviews any findings.